**Conversation state in a production voice assistant**

Conversation State is the Claude Cookbook's name for one challenge in taking a Claude and ElevenLabs voice assistant to production. It consists of maintaining the conversation history across turns so that Claude can reference previous context. The need comes on top of the basic streaming techniques, and the cookbook's Python script `stream_voice_assistant_websocket.py` addresses it by streaming Claude's replies with conversation history.